**Users blocked soon after leaving Standard and Premium seats**

People can be locked out quickly once a Claude Enterprise organization moves from a seat-based plan to the single Enterprise seat. The cause is a change in what gets counted: caps that measured usage credits, spent beyond a Standard or Premium seat's allowance, now measure all usage, so a low cap is reached fast. To prevent this, open Organization settings > Usage ahead of the migration and review the spend limits at the organization, group, and individual levels.